**My understanding is that a 409 `workspace_changed_concurrently` from the Claude API means the whole Workspace request was thrown out and nothing got saved. Is that right?**

Not necessarily. The 409 `workspace_changed_concurrently` error in the Claude API's beta Workspaces endpoints says that another request changed the Workspace and that the setting named in `field` was left as it is. Other changes from your request may be in place, and the error's `message` tells you which ones. To recover, read the Workspace first, for example with Get Workspace:

```
GET /v1/organizations/workspaces/{workspace_id}
```

Then, if you still want the refused change, send the request again.